For several months every test task that Tomás gives his team's coding agent has come back green. He maintains the set for a mobile games studio that uses Claude Code, and he has begun to wonder whether a perfect score still tells him anything.

His doubt is reasonable. These tasks are evals, meaning prompts paired with checks that define an acceptable result, and Claude Academy's AI-native SDLC playbook says to treat them as a live suite. As models improve, cases that once discriminated between good and poor work stop doing so. A set written once and left alone therefore says less over time.

The remedy is to keep adding cases, and the new ones arise from ongoing monitoring. When Tomás's monitoring turns up something the existing tasks do not cover, he writes it as a new eval and adds it to the suite.